**A rule that survives skipped permission checks**

Jonas leads a platform team whose engineers often start Claude Code with `--dangerously-skip-permissions`. He wants destructive database commands blocked anyway, and reminders in chat haven't worked.

A `PreToolUse` hook fits. It is a command, defined in a settings file or a plugin's `hooks/hooks.json`, that runs before a tool executes. `PreToolUse` hooks fire before any permission-mode check in every permission mode, including `dontAsk`. When the hook returns `permissionDecision: "deny"` inside `hookSpecificOutput`, Claude Code blocks the tool even in `bypassPermissions` mode or with `--dangerously-skip-permissions`. Engineers can't escape the policy by changing their permission mode.

Jonas should know the exception. A mod can approve a call that the hook blocked when the machine has no managed settings and no `managed-mcp.json` file, and the session doesn't use `/login` credentials for a Team or Enterprise plan.